Gabriel is laying out a three-person interview screen for a Windows podcast tool: the host and two guests. He wonders whether he can create one big window and send all three cameras into it.

For the Zoom Video SDK for Windows, the Zoom plugin in Anthropic's knowledge-work-plugins repository states the rule as one HWND per video stream. An HWND is a window handle, and each user needs their own. The local user gets one window, each remote user gets another, and each handle goes to that user's `GetVideoCanvas()->subscribeWithView(...)` call, which has the SDK render that user's video into the window:

```cpp
// Each user needs their own window
HWND selfWindow = CreateWindow(...);
HWND user1Window = CreateWindow(...);
HWND user2Window = CreateWindow(...);

myself->GetVideoCanvas()->subscribeWithView(selfWindow, ...);
user1->GetVideoCanvas()->subscribeWithView(user1Window, ...);
user2->GetVideoCanvas()->subscribeWithView(user2Window, ...);
```

Gabriel therefore creates three windows, one per participant.